A developer on a stargazing app has one habit that follows her into every repository, a commit-message style, and one checklist that matters only to this app, for validating star-catalog files. She is hunting for an upload button to give both to Claude Code.

No upload is needed. Agent Skills in Claude Code are filesystem-based: each is a directory containing a `SKILL.md` file, which Claude discovers and uses automatically. Location sets the scope:

```text
~/.claude/skills/    personal
.claude/skills/      project-based
```

Her commit style belongs in `~/.claude/skills/`, and the catalog checklist belongs in the project's `.claude/skills/`. Skills can also be shared through Claude Code plugins.

These Skills are separate from both claude.ai and the Claude API. Custom Skills do not sync across surfaces, so using the checklist on either of those requires uploading it there.